Marco runs a bike repair shop and is filling in the header block at the top of a new instruction file for Claude. He has typed `Parts_Reorder` as its name and wants to add a line for the author.

Both choices conflict with the skill authoring reference in Anthropic's Small Business plugin. In a skill's frontmatter, the YAML block that opens `SKILL.md`, `name` must match the folder exactly, in lowercase with hyphens and no underscores. The `description` is one third-person paragraph that says what the skill does and then when to trigger it.

```yaml
---
name: <matches the folder exactly — lowercase, hyphens, no underscores>
description: >
  <What it does, then when to trigger it. Third person. One paragraph.>
allowed-tools: Read, WebFetch
---
```

Only `name`, `description`, `allowed-tools`, `license`, `metadata`, `compatibility` and `version` are safe fields. Anything else, including Marco's author line, risks the parser rejecting the skill.